**I created a design system in Claude and my two designers say they can't see it. Aren't these visible to the team automatically?**

They aren't. At first, a new design system in Claude can be used only by the person who created it. To bring in reviewers, select Share at the top of the design system's page and invite them. It then shows up in their + > Design system menu under Shared with you. Give edit access to anyone who should be able to change it. Anyone with access to design systems can share with specific people this way, while sharing with the whole organization takes an organization owner. The feature is in beta on Pro, Max, Ultra, Team and Enterprise.